**Q: On Windows, Claude Code can delete files through Bash or PowerShell. Can one `if` rule in my hook cover both?**

It can't, because an `if` rule names a single tool. Use the matcher `"Bash|PowerShell"` so the `PreToolUse` group covers both tools, then give each tool its own handler pointing at one shared script:

```json
{
  "matcher": "Bash|PowerShell",
  "hooks": [
    {
      "type": "command",
      "if": "Bash(rm *)",
      "command": "powershell.exe",
      "args": ["-NoProfile", "-ExecutionPolicy", "Bypass", "-File", "${CLAUDE_PROJECT_DIR}/.claude/hooks/block-rm.ps1"]
    },
    {
      "type": "command",
      "if": "PowerShell(Remove-Item *)",
      "command": "powershell.exe",
      "args": ["-NoProfile", "-ExecutionPolicy", "Bypass", "-File", "${CLAUDE_PROJECT_DIR}/.claude/hooks/block-rm.ps1"]
    }
  ]
}
```

The first handler fires for Bash subcommands matching `rm *`, and the second for PowerShell commands matching `Remove-Item *`.